**Token endpoint and Issuer URL fields in Claude Tag**

**Token endpoint** and **Issuer URL** are the two address fields in Claude Tag's **Connect an authorization server** dialog, opened from the **Authorization servers** section. The first takes the full `https://` address, such as `https://auth.example.com/oauth2/token`. The second takes your server's issuer identifier, the `iss` value it uses, which must be an HTTPS URL on the token endpoint's host. That value becomes the audience of Claude's identity token. Leave it blank only if your server requires the token endpoint URL as the audience. The card's **Audience** row shows the value that will be sent.